Building an internal dashboard, Tomás wants a typed record for the answer he gets when asking which GitHub repositories a Claude Tag Bundle covers, and so far he has been guessing field names from one sample. The Claude API's beta Get Bundle Repositories endpoint, `GET /v1/organizations/claude_tag/bundles/{bundle_id}/repositories`, returns a `BetaClaudeTagBundleRepositories` object with four fields:

- `type`, whose value is always `"bundle_repositories"`
- `bundle_id`, a string
- `repositories`, an array of strings for the repositories with write access
- `read_only_repositories`, an array of strings for those with read-only access

His record therefore needs one constant, one plain string and two string arrays. Each repository is a string entry such as `acme/api`, not a nested object.